**`sra_geo_fetch.py samplesheet` and its options**

The `samplesheet` subcommand of `sra_geo_fetch.py`, part of the nextflow-development skill in Anthropic's bio-research plugin, creates a samplesheet compatible with nf-core pipelines from a GEO study's downloaded FASTQ files. It has three options. `-f/--fastq-dir` is required and names the directory containing the downloaded FASTQ files. `-o/--output` sets the samplesheet path and defaults to samplesheet.csv. `-p/--pipeline` names the target pipeline, which is auto-detected if not specified.

```bash
python scripts/sra_geo_fetch.py samplesheet <GEO_ID> \
    --fastq-dir <FASTQ_DIR> \
    -o samplesheet.csv
```